A nightly cron job copies a folder of notes into the sandbox of a ski-resort snow-report agent and copies it out again each morning. Its author wrote the job because the sandboxes run on the resort's own hardware, and he figured nobody else would move the files.

Memory stores in Claude Managed Agents (beta on the Claude API) replace that job. For cloud environments, Anthropic's infrastructure puts each store into the sandbox. For self-hosted environments, the work falls to the worker, the process he runs himself: it downloads every attached store into the sandbox and syncs the agent's changes back to the store.

Not every worker can do this. He needs one of two:

* the `ant` CLI, version 1.33.0 or later
* `EnvironmentWorker` from the Python, TypeScript, or Go SDK

An `ant` CLI older than 1.33.0 has to be upgraded before he relies on it for memory.